Samuel, a hobbyist who runs a small home-automation project, was following someone's idea for improving the Model Context Protocol (MCP). Nobody stepped up to back it, half a year went by, and now it is closed. He can find no sign that anyone ruled against it or that its writer pulled it.

MCP has a status for this outcome. Among Specification Enhancement Proposals (SEPs), the documents that propose major changes to the protocol, one marked Dormant is a SEP without a sponsor, closed after 6 months.

When Samuel updates his project's readme, he should check the SEP's status first. If it is Dormant, the accurate wording is that the proposal had no sponsor and was closed after 6 months. "Rejected" would name a different status, reserved for SEPs rejected by the Core Maintainers, and "Withdrawn" covers SEPs withdrawn by their author.